A wedding-planning product has two parts in the works: a chat box where couples ask about a florist's page, and an agent that compares many vendors' sites. The team uses Claude Models on Google Cloud (Anthropic managed) and wonders whether both parts can read webpages there.

They can. The web fetch tool is available through both the Messages API and Managed Agents, with all models, on three platforms: the Claude API, Claude Platform on AWS, and Claude Models on Google Cloud (Anthropic managed).

Setup differs between the two. For the chat box, add a `web_fetch` tool to the Messages API request's `tools`, with settings such as `max_uses`, domain lists, `citations` and `max_content_tokens` on it. In Managed Agents, web fetch is on by default once the agent toolset is added. Domain lists (with no paths) and `max_content_tokens` go on the toolset's `web_fetch` entry, while `max_uses`, `citations` and `cache_control` are not available.